A report of connector usage per RBAC group usually needs a readable label beside each `rbac_group_...` identifier. Get Connector Usage, the Claude Enterprise analytics endpoint at `GET /v1/organizations/analytics/connectors`, supplies that label in `rbac_group_name` when name resolution is available. Deleted groups and groups whose names cannot be resolved produce null there, so rows should be keyed on `rbac_group_id`, which stays stable, and the name used for display.